R scripts that rely on your own installation of R can be run by Claude when Claude Science is set to run code directly on Windows. Your installed R is what gets used, as the built-in R of Claude Science isn't working there yet. A workflow built on conda packages isn't supported yet either. Before choosing direct execution on Windows, weigh the risk that malicious code could reach other websites.